A client assertion is the JWT that a Claude Platform OAuth app (beta) presents to `auth.claude.com` when it unlinks a customer. The JWT is for the app's **Expected audience**. Anthropic's samples supply it in one of two ways: they read it from the file that the `CLIENT_ASSERTION_FILE` environment variable names, or you paste it in place of `YOUR_CLIENT_ASSERTION_JWT`. In Python, the file is located like this:

```python
import os
from pathlib import Path

assertion_file = Path(os.environ["CLIENT_ASSERTION_FILE"])
```